**Retrying the switch after a replicas conflict**

If Helm's only complaint while switching a self-hosted Claude Managed Agents environment to Agent Sandbox `v1beta1` is a conflict on `.spec.replicas`, repeat the whole step, not just the middle command, with one flag added. Work in the top directory of the server's release archive, using the environment's own namespace, Helm release, values files and `--set` options:

```bash
kubectl -n cma delete sandboxwarmpools --all
helm upgrade cma kubernetes/chart --namespace cma -f cma-values.yaml --wait --force-conflicts
kubectl -n cma rollout restart deployment
```

The first attempt runs without `--force-conflicts`. A successful upgrade is required before the migration on GKE continues past step 3.